A legal operations manager keeps the company's policies in SharePoint and the team's chat in Slack, but has no paid subscription to regulatory updates. She wants to know what a monitoring tool can plug into and what happens where a link is missing.

The Regulatory Counsel Plugin (`regulatory-legal`) in the anthropics/claude-for-legal repository can work with three kinds of integration: regulatory feed subscriptions, document storage (Google Drive, SharePoint, Box) and Slack. During `/regulatory-legal:cold-start-interview`, the skill has Claude check which of these connectors are set up.

According to the skill, features that have their connectors will work, and features without them "fall back to manual gracefully instead of failing silently." Her SharePoint and Slack are both on the supported list. A feature whose connector she lacks moves to a manual alternative instead.